Accepted in one spot and rejected in another: a few nonstandard keywords behave this way in Claude structured outputs. This fragment passes, though two decimal places aren't enforced:

```json
{ "type": "number", "decimal_places": 2 }
```

Beside a reference, the same keyword causes a 400 error:

```json
{ "$ref": "#/$defs/amount", "decimal_places": 2 }
```

An object or a neighboring `anyOf` fails as well. The affected keywords are `example` and Pydantic's `decimal_places`, `max_digits`, `multiple_of`, `lt`, `le`, `gt`, and `ge`. Claude 5.5 and earlier models differ in some rules.